**Our runner VMs mount an SMB share and have a WireGuard tunnel. Those aren't the runner's traffic, so the Agent Proxy egress rule leaves them alone, right?**

Don't count on that. The nftables runner egress rule for Claude Code's self-hosted Agent Proxy (public beta) can break the VM's own network mounts and tunnels, such as SMB, VXLAN, and WireGuard. For each one that the VM needs, add an accept line in `/etc/claude-runner-egress.nft`, above the last `drop` in the `output` chain. Make these edits before you load the rule. For an SMB server and a tunnel peer, the lines look like this:

```text
ip daddr <smb-server-ip> tcp dport 445 accept
ip daddr <tunnel-peer-ip> udp dport <peer-port> accept
```